**Is capability the only thing that decides my advisor choice?**

*We're planning `claude-haiku-5-5` as the working model and want the strongest Opus guiding it. Opus 5.6 clearly outranks Haiku, so we're safe, right?*

That pairing satisfies the capability rule of the Claude API advisor tool (beta), but a second condition exists. Some advisor models require data retention, and Claude Opus 5.6 (`claude-opus-5-6`) is one of them. If your organization doesn't meet that retention requirement, naming such a model in the tool definition returns `400 invalid_request_error`, the same error that an invalid pairing produces. An organization in that position should use `claude-opus-5-5` as the advisor, which is also valid for a `claude-haiku-5-5` executor:

```json
{"type": "advisor_20260301", "name": "advisor", "model": "claude-opus-5-5"}
```